A procurement analyst tracks suppliers in Vanta and works alongside the colleague who records risks there. Before a planning meeting, she wants to know whether a plugin offers anything for vendors, outside parties or risk.

The Vanta connector plugin, which appears in the Claude marketplace on claude.com, lists three tools on these subjects. The risk tool is `createRiskScenarios`. The one that names vendor custom fields is `createTPRMVendorCustomFields`, and the one that names third-party tickets is `createThirdPartyTicket`.

These sit among the tools of a plugin for reading from and managing a trust management program within Vanta. She and her colleague should each check what they can reach, because availability depends on the features enabled for the connected organization and on each user's permissions.